**Q: Okay, Claude Code is open and I'm staring at an empty prompt. What should I type?**

Try one of these on the repo you're already in. They're the starter prompts from Anthropic's Claude Code communications kit:

- "The test in [file] is flaky — figure out why and fix it"
- "Walk me through how [module] handles [X]"
- "Look at my working diff and tell me what's risky before I push"

Replace the bracketed parts with real names from your codebase. The first prompt suits a bug you want fixed, the second suits code you want explained, and the third suits changes you haven't pushed yet. Before any of them, run `/init` once so Claude writes a `CLAUDE.md` file with your build commands and conventions.